Five permissions in the GitHub App manifest for Claude Code on GitHub Enterprise Server (Team and Enterprise plans) are set to read and write:

- **Contents** lets Claude clone repositories and push branches.
- **Pull requests** covers creating PRs and posting review comments.
- **Issues** is used to respond to issue mentions.
- **Checks** is used to post Code Review check runs.
- **Repository hooks** allows a webhook to be created on a plugin marketplace repository when **Sync automatically** is turned on for that marketplace, on the **Marketplaces** tab or page in claude.ai's **Organization settings**.